**Experienced DLP engineer, new to Claude. What's the pattern with Inference hooks, and where will it differ from what I'm used to?**

The pattern is short. In a Claude Enterprise organization, Anthropic posts the conversation transcript to your AI security server before inference. Your server forwards it to your data loss prevention scanner and denies prompts that carry regulated or classified material.

Two limits shape the design. Verdicts are allow or deny only, so the server can't redact a match or rewrite the prompt and pass along the rest. Prompt checks also don't inspect image-only content: prompt frames (the request bodies for prompt checks) hold no raw file or image bytes, so a screenshot of a document isn't inspected by them.